**My colleague says the OAuth `state` value in our Zoom App is optional bookkeeping and we can skip checking it when the callback arrives. Is he right?**

He is mistaken. The zoom-apps-sdk skill in the partner-built Zoom plugin for Claude says to always validate the OAuth `state` parameter, and its purpose is security: the check prevents CSRF (cross-site request forgery) attacks.

The skill lays out three steps for a Zoom App:

1. Generate a cryptographically random `state` value.
2. Store that value.
3. Verify it on the callback.

Each step matters to the skill's recommendation. The value has to be cryptographically random, it has to be saved so that there is something to compare against, and the comparison has to happen when the OAuth callback comes back.